**`items.sources.reply_mode` in the Claude Tag Slack channels data source**

`items.sources.reply_mode` belongs to the `anthropic_beta_claude_tag_slack_channels` data source of the Anthropic Terraform provider, currently a public beta. The object is read-only and reports the settings level that supplies a channel's `reply_mode` value. Its nested attributes match those of `items.sources.model` exactly: `default`, `slack_channel`, `slack_default`, `slack_grid_channel`, `slack_parent_channel` and `slack_workspace`.

```hcl
data "anthropic_beta_claude_tag_slack_channels" "example" {
  slack_workspace_id = "T0123ABCD"
  include_inherited  = true
}

output "reply_mode_source" {
  value = data.anthropic_beta_claude_tag_slack_channels.example.items[0].sources.reply_mode
}
```